**Q: So I flipped the Review switch in Claude Ship settings and clicked "Turn on," and it just turned on. No GitHub window, nothing. Did I skip a step?**

You didn't. When Code Review for Claude Code turns on immediately and no other window opens, your organization has already linked the Claude GitHub App or added repositories. To include more repositories, click "Add" above the repositories table. This applies to setup for github.com repositories under Organization settings > Claude Ship, which Owners and Primary Owners of Team and Enterprise plans perform. Code Review isn't available for organizations with zero data retention enabled.